File expiry in the Claude Files API, set with `expires_in_seconds` at upload, marks the point after which messages that reference the file fail. It is not a guaranteed-deletion control. An application should therefore not treat an expiry as proof that the file's data has been deleted. Anthropic's Files API documentation covers this under File expiration, which should be read before relying on expiry for data handling.